**Comparing two pictures in a single Claude request (.NET)**

*Hi all! I'd like claude-opus-5-6 to look at a chart on my machine and another one online, then tell me how they differ. One call or two? A full example would help a lot.*

One call covers it. In the Claude API C# SDK, a user message's content list can hold several `ImageBlockParam` entries, base64 and URL sources mixed, plus a `TextBlockParam` with your question:

```csharp
using System;
using System.Collections.Generic;
using System.IO;
using Anthropic;
using Anthropic.Models.Messages;

AnthropicClient client = new();
string imageData = Convert.ToBase64String(File.ReadAllBytes("chart.png"));

var response = await client.Messages.Create(new MessageCreateParams
{
    Model = "claude-opus-5-6",
    MaxTokens = 1024,
    Messages =
    [
        new UserMessageParam
        {
            Content = new List<ContentBlockParam>
            {
                new ImageBlockParam { Source = new Base64ImageSource { Data = imageData, MediaType = MediaType.ImagePng } },
                new ImageBlockParam { Source = new UrlImageSource { Url = "https://example.com/chart.jpg" } },
                new TextBlockParam { Text = "How do these charts differ?" },
            },
        },
    ],
});
```

The client and request types come from the `Anthropic` and `Anthropic.Models.Messages` namespaces.